**What to ask for when requesting a design doc**

A request for a design doc can name the change, ask for research, list the parts of the document and reserve some of the work for the author. Claude Academy's sample prompt for Claude Cowork does all four. The change is "moving our event pipeline from batch to streaming." The research is "prior art and architecture constraints." The parts, drafted in the team's RFC template, are "problem, goals and non-goals, two or three approaches with trade-offs, the recommendation, and open questions." The prompt ends by telling Claude that the author will fill in the parts only they know.